**Runner dies seconds after launch. Will tighter retries get it through?**

*My Claude Code self-hosted runner quits a few seconds after starting, every time. I'm thinking of dropping the restart delay so it retries more often and eventually catches.*

Faster restarts won't help. What you describe is a failed start: the runner can't start with the configuration or the host it was given, so it exits within seconds, and it exits the same way on every restart.

Someone has to read the runner's output and fix the cause. Look for the line it prints before exiting, which contains `[runner:fatal]` for most causes or begins with `error:` for some. Meanwhile, have your supervisor wait longer between restarts, not shorter. This applies to runners in Claude Code self-hosted environments, which are in public beta on Team and Enterprise plans.